Deciding what to mitigate during an incident, and when, stays with people in Anthropic's On-Call Kit. Opening an incident record and closing an incident are likewise always human actions, and the fix is deployed either by a person or by gated automation. Claude's share of the work is collecting evidence, proposing a fix, verifying the result and communicating. The kit treats this split as fixed and not open to negotiation, and it is written down in the repository's `CLAUDE.md` file.